Whether PDF content stays on a computer depends on two separate things when Claude Desktop works with documents through a local plugin. File handling (reading, rendering, editing and saving) happens on the machine, with no upload to a separate PDF service. Anything passed back through MCP, whether text, images or metadata, may still fall under the chosen host's or model provider's data terms. This is how the Claude marketplace listing describes privacy for PDF Tools, which also leaves it to Claude Desktop users to pick the folders it can read or write.